**Telling apart the IDs collected while onboarding an EFS customer**

A platform that onboards an end customer to Enterprise Frontier Safeguards (EFS) on Amazon Bedrock ends up with several Anthropic IDs, and the first characters show which is which. The ID attested to when confirming eligibility names an eligibility list, as in `elst_011CZkZEw1jJdr7oATSiWoB2`. The ID that identifies the end customer names a user profile, as in `uprof_011CZkZCu8hGbp5mYRQgUmz9`. When the request that links the customer's Bedrock project to that profile succeeds, the response carries an ID whose prefix is `bewo_`.